**What stops a photo first: area or length?**

Area usually does. On a Claude API model outside the Claude 4.7 and later group, a 1200x1200 photo is well inside the 1568 px edge cap, yet it shrinks to 1092x1092. A thin 3000x300 strip is a case where length governs, ending at 1568x157. Most photos and screenshots behave like the square, because their size is settled by this expression reaching the model's cap (1568 here, 4784 on Claude 4.7 and later):

```
ceil(width / 28) * ceil(height / 28)
```

That product is the image's visual-token cost.